**Adding in-flight summaries to InvokeModel code**

Code that already calls Claude through the InvokeModel API can request a summary while its conversation keeps running by placing `compact-2026-09-04` in the body of the request. The chosen model must be one of these: Claude Haiku 5.5; Sonnet 4.6, 5, 5.5 or 5.6; Opus 4.6, 4.7, 4.8, 5, 5.5 or 5.6; Mythos 5.1 or 5.2; or Fable 5, 5.1 or 5.2. That is how background compaction, which has beta status, is delivered on Amazon Bedrock (bedrock-runtime).